**`api_key:` in the Ruby constructor and when it is justified**

`api_key:` gives `Anthropic::Client.new` an explicit API key in Anthropic's Ruby SDK. Its use is reserved for the case where one specific key must be injected. Local development, including work on Claude Managed Agents, is better served by leaving the keyword out, so that the client resolves credentials from the environment and no key is hardcoded.

```ruby
# Only when a specific key must be injected
client = Anthropic::Client.new(api_key: "your-api-key")

# Preferred for local development
client = Anthropic::Client.new
```